**Case study: the change that wasn't in any turn**

A developer using Claude Code v2.1.287 in fullscreen rendering, inside a git repository and with a terminal wider than 110 columns, sends two prompts. In the first turn Claude edits `auth.py`. In the second it edits `routes.py` and also runs a shell command that rewrites `config.json`.

He runs `/diff`, the command that shows working-tree changes without leaving Claude Code: Claude's edits so far plus whatever else is uncommitted. Because fullscreen rendering is active, the diff panel opens beside the conversation and keeps updating. Under the classic renderer he would have seen the diff dialog above the prompt and closed it after reading.

To see only the second turn, he clicks the `source` picker in the panel's header, which is available now that Claude has edited files. He moves to `T2` with `Up` and `Down` and presses `Enter`. The view shows `routes.py`, but `config.json` is absent.

The reason is how turn views are built. In both the panel and the dialog they come from Claude's file edits, not from git, so anything changed through a shell command is visible only under `Current`, the working-tree view. He picks `Current`, and `config.json` is listed.

Wanting an explanation, he clicks `ask` to the right of that file's name. The button changes to `asked ✓` and stays that way until he sends his next prompt, which includes the file's diff. He leaves the other `ask` buttons alone, since asking about another file would replace the `config.json` diff.